A retrieval-augmented generation (RAG) chatbot that relies on MongoDB needs a way for its Python code to interact with the database. The Claude Cookbook notebook from March 6, 2024, which pairs Claude with MongoDB to build a venture capital tech analyst bot, divides the work among libraries: `anthropic` reaches Claude and `voyageai` reaches the embedding models. Database interaction falls to the Python toolkit PyMongo, whose pip name is `pymongo`.